Before upgrading, the developer of a Go-based travel itinerary bot wants to know how much of the conversation code must be rewritten. The bot creates user turns with a helper function and appends Claude's replies to the history by converting each response.

Those lines can stay as they are. Version 2 of the Claude API's Go SDK turns `MessageParam`, the request message type, into a union with one type per role, but the helpers are unaffected. `NewUserMessage`, `NewAssistantMessage` and `NewBetaUserMessage` behave as they did in v1, and so do the `ToParam` methods on `Message` and `BetaMessage`. Code that builds messages through these needs no edit.

The JSON that the SDK sends for messages is also the same as before, with one exception: the keys of a beta system message come in a different order. If the bot's tests compare serialized beta system messages as raw text, that ordering is the thing to review.